**Finding where a Claude Tag channel setting comes from**

To learn which settings level supplies a Claude Tag Slack channel's on/off state, session environment or guest policy, a Terraform user reads an attribute with six nested levels: `default`, `slack_channel`, `slack_default`, `slack_grid_channel`, `slack_parent_channel` and `slack_workspace`. The list is the same for all three settings, and none of the levels can be configured, because they are read-only. In the beta Anthropic Terraform provider, these attributes belong to the `anthropic_beta_claude_tag_slack_channel` resource:

```text
sources.enabled
sources.environment_id
sources.guest_policy
```